**Q: So I sent one `user.message` to my Claude Managed Agents session, and my log shows it coming back on the stream twice with the same ID. Did I double-send somehow?**

You didn't. Compare the `processed_at` field on the two copies. For client-sent events such as `user.message` and `user.interrupt`, it's `null` while the event is queued behind earlier ones, and it's populated once the agent processes the event. The same event therefore shows up on the stream twice: once with `null`, once with an ISO 8601 timestamp. One exception is a `user.interrupt` sent while the session is paused at its budget, which never appears at all.